**Leaving `workflows` out of my `multiagent` config turns them off, right? (Claude Managed Agents)**

No. With the `multiagent_20261001` type (beta), dynamic workflows are on by default and stay on unless `workflows` is `{"type": "disabled"}`. The recommendation is to keep them on and say in the coordinator's `system` prompt which tasks start a workflow run, a mode built for work with many pieces. In the Python SDK:

```python
lead = client.beta.agents.create(
    name="Review lead",
    model="claude-opus-5-6",
    system="For a change across many files, start a workflow run that reviews them in parallel.",
    multiagent={
        "type": "multiagent_20261001",
        "subagents": {"type": "enabled", "predefined_agents": [reviewer.id],
                      "inline_agents": {"type": "disabled"}},
        "workflows": {"type": "enabled", "predefined_agents": [reviewer.id],
                      "inline_agents": {"type": "disabled"}},
    },
)
```

Here `reviewer` is an agent you created earlier. The exceptions are a user who said not to use workflows or asked to keep the agent's cost down. With workflows on, give the session a budget.